**Q: I assumed Anthropic's life sciences roadmap keeps the AI pilot in a sandbox through the second month. Is that how it works?**

No. Days 31–60, the "Prove" phase of the 90-day pilot roadmap in Anthropic's Enterprise AI Transformation Guide for Life Sciences, take the pilot live inside actual studies and submissions rather than sandboxes. The condition attached is human review on every output. During this phase the team also tracks metrics weekly, reviewing adoption, efficiency and quality numbers as they come in, so that friction gets caught while there is still time to fix it.